The Model Context Protocol (MCP) provides a single, standardized format for connecting tools to Claude and other AI applications. Anthropic contrasts it with the situation that came before, when every application and database required custom code to connect with large language models. Google Drive needed its own integration, Slack needed another, and Figma needed yet another.